**Claude made new calls, and an old one has output ready**

An application owes Claude answers to the calls in its latest response and also holds output from a slow custom tool called earlier. Both go out together in a single `user` message. If the latest call was to `wait`, its answer looks like this:

```json
{"type": "tool_result", "tool_use_id": "toolu_02", "content": "A result arrived."}
```

Beside it sits a second `tool_result` carrying the earlier call's ID and output, which async tools on the Claude API term a late result. Different handling applies when the latest response has an unanswered server tool call or MCP connector call.